An e-learning vendor pointed all of its automated lesson-drafting work at a single claude.ai project, which piled up roughly 6,200 sessions. When the product line was retired, the removal call was rejected at once, and no one could find a thread tied to the owner's computer.

Size alone can explain it. The Compliance API's Delete project endpoint can refuse a project in the new projects experience that has more than 5,000 sessions. The refusal looks the same as for a session that blocks the delete: 409 Conflict, with nothing deleted.

The developer can treat the project as intact after this response. The tool's error message for a 409 should name both possible causes, a blocking session or a count above 5,000, and the tool can warn ahead of time when a project is past that number. Delete project is available only to Claude Enterprise organizations and requires `delete:compliance_user_data`.